The `uninstall` skill of the Legal Builder Hub, a plugin in Anthropic's claude-for-legal repository, sets four safety rules for Claude:

1. Only uninstall community skills installed through the hub.
2. Never uninstall a first-party plugin's skill.
3. Confirm before removing files.
4. Log the uninstall.

The first two rules limit which skills the command may remove, while the last two govern how a permitted removal is carried out and recorded.